**Refusal retry fails on a continued conversation**

Fallback is configured, a refusal arrives on a request that continues a Claude message thread, and the retry fails. The cause is a pairing that can't hold: a different `model` with the same `thread`, when a thread keeps one model. The beta client-side fallback middleware produces that pairing because it changes the first field and keeps the second. Omit `thread` from requests, and check the tool runner, where a thread is on unless you turn it off. The failure is reported as `thread_fingerprint_mismatch`.